The Harvest plugin for Claude bases its financial summaries on the invoice line items that Harvest returns. Its marketplace listing attaches a warning to those summaries: "they are not an authoritative statement of project profitability." A user who asks Claude for such a summary through the plugin is therefore seeing figures drawn from invoice lines, and the listing does not present them as a definitive account of a project's profit.